# How the `anthropic_models` data source describes model capabilities

The Anthropic Terraform provider (`anthropics/anthropic`), which is in public beta, includes a data source named `anthropic_models`. It returns a read-only list called `items`, and each model in that list has a `capabilities` object that maps capability names to their support details. These capability objects come in simple and branching forms.

**Simple capabilities.** The objects `async_tools`, `batch`, `citations`, `code_execution`, `image_input` and `pdf_input` under `items.capabilities` each hold exactly one attribute. It is a read-only Boolean named `supported`, and it says whether the model supports that capability. The answer for the Batch API, for instance, is found at `items.capabilities.batch.supported`.

**Branching capabilities.** Other objects carry a read-only `supported` Boolean and also contain nested attributes that give finer detail. Three of them are:

- `items.capabilities.context_management` covers context management support and the available strategies. Beside `supported`, it nests three strategy attributes: `clear_thinking_20251015`, `clear_tool_uses_20250919` and `compact_20260112`.
- `items.capabilities.effort` covers effort (`reasoning_effort`) support and the available levels. Beside `supported`, it nests five levels: `low`, `medium`, `high`, `xhigh` and `max`.
- `items.capabilities.server_tools` covers two server tools. Beside `supported`, it nests `code_execution` for the code execution tool and `web_search` for the web search tool. Its `supported` value is true when the model supports at least one of the two tools.

The name `code_execution` therefore appears at two levels. Directly under `capabilities`, it is a simple object that says whether code the model runs in the code execution tool can call the request's other tools. Under `server_tools`, it says whether the model supports the code execution tool itself.